**Q: We're a Microsoft 365 shop. Where does brand discovery in the Brand Voice plugin start looking?**

It starts with marketing or communications SharePoint sites. The search strategies in Tribe AI's Brand Voice plugin describe those sites as the most common location for brand docs and note that enterprise organizations often centralize brand documentation on SharePoint. The next step is the document libraries within those sites, searched for PDF brand guides and PowerPoint brand decks with queries such as "brand guide", "brand book" and "editorial guidelines". The discover-brand skill is also told to use SharePoint metadata to find brand-tagged content.